**Timeline: the evolution of AI at work, as Anthropic describes it**

The foreword to Anthropic's guide "Deploying Claude across your organization" says that "the trajectory has been fast." It sorts the history into three product stages, each with a short label, and it also describes what workplace AI looked like in 2024.

**2023: Claude.** The label for the first stage is "Collaborate with Claude." People asked questions and got answers.

**2024: the chat window.** In this year, by the guide's account, using AI at work meant interfacing with a chat window.

**2025: Claude Code.** The second stage is labeled "Build with Claude," and what it enables is accelerating development cycles and shipping faster. Claude Code put an agent at the command line, and developers started delegating hours of work at a time.

**2026: Claude Cowork.** The third stage carries the label "Delegate to Claude." Anthropic says that Claude Cowork brings the capability that developers got from Claude Code to the desktop, for everyone else at a company. The guide names analysts, lawyers, account executives, product managers and marketers, and adds "and more." Claude Cowork connects to a person's desktop and files so that it can complete tasks end to end.

Read in order, the three verbs are collaborate, build and delegate. The interfaces that the guide mentions also change across the period, from a chat window in 2024 to the command line in 2025 and to the desktop in 2026.